**How do I tell generator commits from human ones in anthropic-sdk-python's git history?**

Look at the commit trailers. Every commit that the SDK's code generator produced carries a `Stainless-Generated-From: <sha>` trailer, while a hand-written commit has none. The SHA in that trailer identifies the generator's own output for that commit, with no custom code in it, which makes it a clean baseline for comparison. The repository's CLAUDE.md gives this command to find the latest one:

```sh
git log -1 --grep='Stainless-Generated-From' --format='%(trailers:key=Stainless-Generated-From,valueonly)'
```

It prints the SHA value from the most recent commit that has the trailer.